The callback handler of a veterinary-supply ordering assistant logged `access_denied` when a curious distributor tried to connect their organization, and the developer cannot find any switch that opens the door wider.

This is how an unpublished Linked billing app behaves on Claude Platform (beta). While the app isn't live, its **Who can link** setting shows **Test users only**, and that setting is locked. Only people on the app's **Test users** list may link their organizations, and every app keeps a separate list, so being a tester on a sibling app doesn't count. Anyone else is refused on the approval page; if that person then goes back to your app, the app receives `access_denied`. To let the distributor in before launch, someone with the Admin role adds them to this app's **Test users** list in the Claude Console.